WebSockets and Server-Sent Events are the usual channels for getting Claude's streamed text from a server to a frontend when an application uses Amazon Bedrock's `converse_stream`. Printing each chunk works in a notebook or script, but a real application typically forwards every chunk to the frontend over one of these two transports. The user interface then updates in real time, displaying the response as it grows.